"Large context issues" is the troubleshooting category in Anthropic's "The Complete Guide to Building Skills for Claude" for cases where a skill seems slow or responses are degraded. The guide gives three causes. The skill's content may be too large, too many skills may be enabled simultaneously, or all content may be loaded instead of using progressive disclosure, the approach of not loading everything at once.